**Controlling how far work travels in a Claude organization**

On Claude Team and Enterprise plans, a staff member's work can reach colleagues, everyone in the organization, or people outside it. An Owner governs each route through its own setting, and a nonprofit should line these settings up with its written AI use policy.

Projects are the first route. Project sharing and public projects are both permitted by default on the two plans, where "public" means visible to everyone in the organization. Most organizations can leave the default alone. Those whose teams handle confidential casework should switch Public projects off, a control found under Organization settings > Data and privacy.

Artifacts are the second, and they can leave the organization through email invitations and links. Outside sharing is configured in Organization settings > Artifacts. The right value follows from the policy's human-review rule, which in Anthropic's sample wording says that a staff member reviews anything AI produces before it is sent externally, published, or used to make a decision about a person.

Skills are the third route, since publishing one gives it to all staff. In Organization settings > Plugins & skills, the Publishing setting should read Requires review. An Owner then has to approve each skill before the rest of the organization receives it.

User feedback on chats has its own control. The Rate chats setting, also under Organization settings > Data and privacy, is either on or off. The Owner checks its current position, picks one, and notes the decision in the policy. If feedback stays on, the sample policy adds a line asking staff not to submit feedback on conversations that contain client or donor details.